**Investigation fields written by `root-cause-capa`**

`root-cause-capa` writes four investigation fields to the quality register record in Anthropic's claude-for-manufacturing plugin. `eight_d_step` is the last discipline drafted in the 8D investigation and stays null until an 8D is drafted. `leading_cause` is one line giving the top-ranked candidate, labelled as a candidate and never as established. `supplier_caused` is a boolean or null. `effectiveness_check_due` is set only when a date has been committed.

```yaml
eight_d_step: "D5 drafted; D6 and D8 placeholders"
leading_cause: "Candidate: bar stock from heat H-4140-2291 out of straightness spec"
supplier_caused: true
```